**Send returned an error on my message thread. Should I just resend the same user message?**

Check first. When `Send` or `SendStreaming` fails on a message thread (beta) in the Anthropic Go SDK, compare `thread.Messages()` with what it was before the call.

If it is longer, the thread kept your message. Retry by calling `Send` with no messages, because sending the message again would repeat it in the conversation:

```go
reply, err := thread.Send(ctx, anthropic.BetaMessageThreadSendParams{})
```

If `thread.Messages()` did not grow, the message was not kept, so make the same call again. In either case, per-call values must be passed again after a failed call or broken stream.